**Q: I'm new to the Anthropic Terraform provider. How do I tell from `anthropic_models` whether a model takes PDFs or images?**

Read the `supported` Boolean inside the matching capability object. The `anthropic_models` data source of the Anthropic Terraform provider (`anthropics/anthropic`) returns models in `items`, and each item has a `capabilities` object. Six of its nested objects each hold one read-only Boolean attribute, `supported`, and nothing else:

```
items.capabilities.async_tools.supported
items.capabilities.batch.supported
items.capabilities.citations.supported
items.capabilities.code_execution.supported
items.capabilities.image_input.supported
items.capabilities.pdf_input.supported
```

For your case, `pdf_input.supported` says whether the model accepts PDF content blocks, and `image_input.supported` says whether it accepts image content blocks. The same pattern covers the Batch API (`batch`) and citation generation (`citations`). Note that `pdf_input` itself is an object, so the true or false value sits one level down, in `supported`.